**Spotting a mismatched plugin suggestion in Claude Code**

Before installing a plugin that a CLI suggests through a `<claude-code-hint />` tag, a Claude Code user can compare the plugin with the command that produced the suggestion. Claude Code displays the first word of the shell command Claude ran, in a line such as "The example-cli command suggests installing a plugin.", along with the plugin's name, marketplace and description. All of this appears in the **Plugin recommendation** dialog.